**Listing profiles with AWS credentials**

Chen's team at an energy analytics firm uses Claude Platform on AWS. He copied a colleague's command for listing user profiles, but it points to `api.anthropic.com` and expects an Anthropic API key, while his shell holds AWS credentials.

The beta List User Profiles endpoint, `GET /v1/user_profiles`, has its own request form on Claude Platform on AWS. It uses a regional host, has curl sign the request through `--aws-sigv4`, and names the workspace in a header:

```bash
curl https://aws-external-anthropic.$AWS_REGION.api.aws/v1/user_profiles \
    -H 'anthropic-version: 2026-10-21' \
    --aws-sigv4 "aws:amz:$AWS_REGION:aws-external-anthropic" \
    --user "$AWS_ACCESS_KEY_ID:$AWS_SECRET_ACCESS_KEY" \
    -H "x-amz-security-token: $AWS_SESSION_TOKEN" \
    -H "anthropic-workspace-id: $ANTHROPIC_AWS_WORKSPACE_ID"
```

Before running it, Chen sets `AWS_REGION`, which appears in both the host and the signing string. He also sets the access key pair for `--user`, the session token for `x-amz-security-token`, and `ANTHROPIC_AWS_WORKSPACE_ID`. The endpoint lists his organization's profiles, newest first by default.